**Keeping default timeouts when I supply my own async HTTP client**

*My service calls Claude with `AsyncAnthropic` from the Anthropic Python SDK. I need to customize the HTTP layer, but I don't want to lose the timeouts and connection limits that the SDK sets up. Is `httpx2.AsyncClient` the right thing to pass?*

Pass `DefaultAsyncHttpxClient` instead. The SDK is built on `httpx2`, an API-compatible fork of `httpx`, and it offers two client classes that preserve its default configuration, timeouts and connection limits included. `DefaultAsyncHttpxClient` takes the place of a raw `httpx2.AsyncClient`, and `DefaultHttpxClient` takes the place of a raw `httpx2.Client` in synchronous code. Either one goes in the `http_client` argument. That argument must be an `httpx2` client, so a client from the separate `httpx` package raises a `TypeError`.